**Three franchise owners, three clouds**

A vendor sells software to laundromat chains, and its newest feature has Claude order detergent and spare parts on wholesalers' websites. One customer reaches Claude through Amazon Bedrock (bedrock-runtime), another through Claude Platform on AWS, and a third through Microsoft Foundry (hosted on Azure). The lead developer fears maintaining a different Sonnet version for each.

That is unnecessary. The feature uses the browser use tool (`browser_toolset_20260801`), in which the vendor's code runs the browser and Claude directs it. Claude Sonnet 5.6, Claude Sonnet 5.5, and Claude Sonnet 5 are each listed for the tool, through the Messages API, on all three of those platforms. She can test one Sonnet version and ship it to every customer. The complete model lists for the three platforms do differ, so a later move to another model family needs a fresh check.